**How to shape a sales agent's behavior: steps from Anthropic's buying agent team**

Anthropic's sales team built a Claude-powered buying agent on Claude Managed Agents (beta) to answer prospects and recommend plans. These steps follow lessons that Carl Johnson, a sales development leader at Anthropic, reported on September 30, 2026. They describe his team's experience with that agent, and he did not name the Claude model version it used.

1. **State a goal.** Johnson's phrase is "Give Claude a goal, not rules." The team found that explaining the purpose worked better than a detailed list of instructions. This sentence was more effective than laying out every qualification requirement in a flowchart:

   "Your goal is to understand customer requirements, qualify prospects, and recommend the best plan"

2. **Trim the prompt and supply context.** After experiments with prompts of varying length, complexity and structure, the team concluded that "less is more" worked best. Johnson's explanation is that today's models can understand complex, nuanced goals and work backwards from them. In practice the team gave Claude the knowledge it needed, such as what seat-based pricing covers or when billing cycles run.

3. **Keep subject matter experts (SMEs) in the development loop.** Claude Managed Agents and Claude Code saved Anthropic's engineers time, and they spent more of it with the sales team. The agent was tested early and often, which led to quick iterations.

4. **Focus on what is right for the customer.** The buying agent often points small teams to the Team plan instead of Enterprise, because in some cases that is the right answer for them. The sales team decided to count this as a feature, reasoning that a buyer who lands on the right plan instead of being upsold is more likely to stay and have a better experience.